An admin who already runs Claude Desktop centrally and wants the same control over Claude inside Excel, PowerPoint, Word, and Outlook can use the console that is already in place. Enabling sign-in from the Office add-in and adjusting its settings both happen there. The add-in in question is Claude for Microsoft 365, and the shared place to administer it alongside Claude Desktop is the Enterprise Admin Console.